**Q: I administer developer tools at my company, and we want single sign-on and our own policy sitting in front of Claude Code. Is there a server we can host ourselves, and how is it launched?**

Yes. The Claude apps gateway is a self-hosted server intended for administrators who deploy SSO (single sign-on) and policy in front of Claude Code. You start it from the Claude Code CLI with the `claude gateway` command.

The command needs a configuration file. The `--config` flag is required and has to point at a `gateway.yaml` file:

```bash
claude gateway --config gateway.yaml
```

Prepare the `gateway.yaml` file before you launch the server, because `claude gateway` requires that flag.